**Content Programs and Third-Party Placements in the AirOps AI Marketing Platform: A Comparison**

AirOps says it helps marketing leaders win AI search through strategy, content systems, and multichannel execution. For its AI Marketing Platform it lists four activities: building an AI content program, earning trusted third-party placements, amplifying influential voices and channels, and engaging key communities. The first two both concern where a brand appears, and they differ in how the brand gets there.

| | Build an AI content program | Earn trusted third-party placements |
|---|---|---|
| What the user looks for | How the brand shows up, and key content opportunities | Brand placements on high-impact sites |
| What the user then does | Publishes content that closes the gaps | Secures the placements |
| Steps AirOps names | Measure, identify, publish | Identify, secure |

**The content program** starts with measurement. AirOps says users first measure how their brand shows up, then identify key content opportunities, and then publish content that closes those gaps. The output is content that the user publishes.

**Third-party placements** point outward, to sites run by others. AirOps says the platform helps users identify and secure brand placements on high-impact sites that AI engines trust. The word "trusted" in the activity's name matches that criterion: the target sites are ones that AI engines trust.

Both activities include an identification step. In the content program the user identifies opportunities for content, while in the placement activity the user identifies placements on outside sites. Each description reflects AirOps' own account of its platform.